**Code review: a Python handler for Compliance API local session messages**

This function processes one parsed response from GET `/v1/compliance/apps/sessions/local/{local_session_id}/messages`. The `cursor` argument is the `page` value that produced the response.

```python
KNOWN = {"not_captured", "client_aborted", "cmek_key_revoked",
         "retention_elapsed", "oversize", "not_yet_available"}

def handle(body, cursor, retry):
    owner = body["session"]["user"]["email_address"].lower()
    for msg in body["data"]:
        prov = msg["provenance"]
        if prov and prov["type"] == "content_unavailable":
            if prov["reason"] not in KNOWN:
                raise ValueError(prov["reason"])
            if prov["reason"] == "not_captured":
                print(owner, "no record exists")
            if prov["reason"] == "not_yet_available":
                retry.append((cursor, msg["id"]))
    return body["next_page"]
```

**The first line fails on every call.** `session.user.email_address` is always null on this endpoint, which does not resolve email addresses. Remove the lookup.

**The `ValueError` is too strict.** `KNOWN` correctly lists the six documented reasons why a turn's content cannot be returned, but callers should tolerate unrecognized values. Log the reason and continue.

**"No record exists" overstates `not_captured`.** The value says that the content was not captured for compliance retrieval. Content withheld by the storage layer's access policies gets the same reason, or `not_yet_available` while the turn is recent, so a record may have been stored.

**The retry key is unreliable in both parts.** A cursor already held may not return a `not_yet_available` turn again, and the messages can have `id`s different from the placeholder's once content arrives. Queue the session and reread it from its first page.

**The return statement is correct.** It passes along the opaque `page_` cursor without parsing it, which suits a format that may change without notice. The caller stops when the value is null.